A solo developer who runs a Slack community wants a bot that answers when tagged and replies in the same thread. He would rather not maintain storage or hold a connection open for it.

The Managed Agents: Slack quickstart in Anthropic's claude-quickstarts repository fits. It is a Slack bot backed by a Claude Managed Agent, built as a stateless webhook bridge. There is no database and no long-lived connection.

An `@mention` creates a Managed Agents session, and the channel and thread are stored in the session metadata. The `session.status_idled` webhook later reads that metadata back and posts the reply in-thread. The session itself carries the reply's destination, which is why his bridge needs nowhere else to record it.